"Building multi-agent systems: When and how to use them," published by Anthropic on January 23, 2026, said that multi-agent systems (several LLM instances with separate contexts, coordinated through code) were often being applied in situations where a single agent would perform better. Anthropic qualified the point by noting that this calculus continues to evolve as models improve. It also reported having seen teams invest months in elaborate multi-agent architectures, only to discover that improved prompting on a single agent achieved equivalent results.